Before releasing a music-lesson app, Sofia wants a quick hands-on check that video joining works from start to finish on each device she supports.

The Video SDK Token Contract Test Spec in the partner-built Zoom plugin provides a client-side smoke test, a short end-to-end check meant to run on all platforms (Android, iOS, macOS and Unity). It has five steps:

1. Request a token with the same `sessionName` pattern and a unique `userName`.
2. Join the session using the returned token.
3. Confirm the join success callback or event.
4. Start local media and verify the participant state event.
5. Leave the session and verify the cleanup callback or event.

Sofia repeats the sequence on each client, keeping the `sessionName` pattern constant and giving every run its own `userName`, so the test covers token request, join, media and exit.